`monta-charger-troubleshooting` is a skill in the Monta plugin for Claude. Its job is to find out why a Monta charge point is failing, and it does so by asking Monta AI about that charge point. It is intended for questions about why a charger, charge point or charging station fails, won't charge, keeps stopping or delivers no energy.